Specialized Access in Anthropic's Cyber Verification Program (CVP) is not granted on the basis of operating critical infrastructure alone. The tier exists for teams whose work requires authorized, high-risk offensive testing of critical systems. Most critical infrastructure operators are suited to Defense Access, the tier that covers security operations, incident response, malware analysis, detection engineering, and vulnerability triage and validation.